**Which hosts receive the real key**

A key meant for one service can be sent to every host the sandbox reaches if its vault credential is left `unrestricted` in Claude Managed Agents (beta). Narrowing it to exact hostnames prevents that. Wildcards, shared-hosting domains and header-echoing hosts are poor choices, since whatever a host returns arrives in the sandbox without redaction. Reachability is a separate matter that the environment still has to grant. The control is the credential's own `networking` setting, set to `limited`.